A backend developer grants temporary network access to individual jobs and asks how to take it back, especially when a job fails to launch at all.

In the Anthropic Sandbox Runtime, such access is a per-command allow list, registered under a `commandId` with `registerCommandNetworkLists`. The README's example removes it on two events, `exit` and `error`, the second covering a child that never started:

```typescript
const child = spawn(wrapped, { shell: true })
const unregister = () => SandboxManager.unregisterCommandNetworkLists(commandId)
child.once('exit', unregister)
child.once('error', unregister) // the child never started
```

`unregisterCommandNetworkLists` is a no-op for an id that has no list, so calling it twice does no harm. Registering an id again replaces its list, and `reset()` removes every registration. Prompt removal matters because a registration that outlives its command widens the window in which its id is worth presenting.